Two teams at a university media lab share one meeting-recording bot, but one team's servers run Ubuntu and the other's run CentOS. Wen, the lab's system administrator, needs a package list for each.

The bot is built on the Zoom Meeting SDK for Linux, a C++ library for headless meeting bots. The meeting-sdk/linux skill in the partner-built Zoom plugin (GitHub repository anthropics/knowledge-work-plugins) lists the development dependencies separately for each distribution, installed with `apt-get install -y` on Ubuntu and `yum install -y` on CentOS:

```bash
# Ubuntu
apt-get install -y build-essential cmake \
    libx11-xcb1 libxcb-xfixes0 libxcb-shape0 libxcb-shm0 \
    libxcb-randr0 libxcb-image0 libxcb-keysyms1 libxcb-xtest0 \
    libglib2.0-dev libcurl4-openssl-dev pulseaudio

# CentOS
yum install -y cmake gcc gcc-c++ \
    libxcb-devel xcb-util-image xcb-util-keysyms \
    glib2-devel libcurl-devel pulseaudio
```

Both commands include cmake and pulseaudio. The compiler, xcb, GLib and curl packages carry different names on the two systems, so Wen keeps one command per distribution.